**Since the setup component renews the proxy's certificate on our Claude Enterprise MCP tunnel, I assume it swaps out the CA when that gets old too?**

Don't count on that. Renewing the server certificate and replacing the certificate authority (CA) are different jobs. The tunnel stack's setup component renews the server certificate under the setup token and "your own CA" options, but replacing the CA in time is up to you.

This is true under every certificate option: setup token, your own CA, or your own server certificate. Even with a setup token, where the setup component created and added the CA, you track the expiry date and replace the CA in time.